**`ANTHROPIC_WORKSPACE_ID` and the global `--workspace-id` flag**

`ANTHROPIC_WORKSPACE_ID` is the environment-variable equivalent of the global `--workspace-id` flag in `ant`, the Claude API's CLI. Either one supplies a workspace ID of the form `wrkspc_...`, which `ant` sends as the `anthropic-workspace-id` header. This is meant for API keys scoped to the organization.

```bash
export ANTHROPIC_WORKSPACE_ID=wrkspc_...
ant models list
```

Admin API commands differ: they define a `--workspace-id` of their own, and it names the workspace that the command manages.